A travel-booking agent on the Claude API reasons carefully when the user first asks for a trip. Then it calls a flight search tool, gets the results and picks a flight with no further reasoning shown. The developer raised the thinking budget and saw no thinking appear after the tool output.

The agent uses extended thinking, the deprecated mode that sets a fixed budget with `budget_tokens`. In this mode, thinking happens once, at the start of the turn, unless the request sends a beta. Interleaved thinking, meaning thinking after tool results, comes from this one:

```text
interleaved-thinking-2025-05-14
```

Sending it solves the problem on the models where interleaving works, so the developer should confirm that the agent's model is among them. Claude Opus 4.6 ignores the beta and needs adaptive thinking instead.